**Briefing: First-year results of Claude at NBIM**

*Subject.* Norwegian Bank Investment Management (NBIM), which manages Norway's sovereign wealth fund, deployed Claude across its organization. The results below are those that Anthropic's financial services guide to building autonomous AI agents reports for the first year.

*Efficiency.* NBIM's AI transformation reached a 20% efficiency improvement by June, which the guide lists among the measurable results of that first year.

*Usage.* With only 700 users, NBIM recorded more than 350,000 conversations in Claude. Staff also created more than 65,000 projects and more than 172,000 files, for purposes that ranged from investment analysis to HR support.

*Analyst workflows.* The guide reports three changes for analysts: they could analyze more companies, run their analysis more frequently, and improve its quality. Adoption was organization-wide, and employees turned to Claude for complex financial analysis, for coding and for personal productivity.

*What employees said.* Staff reported that they could spend their attention on more strategic and enjoyable work in place of tedious tasks. NBIM's Head of Service Provider Management gave a concrete case: "I can now move on from tedious requirements writing to improving our processes, following up more on vendors, or doing greater budgeting."